**What commands shut down the dispatcher and sandboxes before a restore swap?**

*I'm new to operating self-hosted Claude Managed Agents on Kubernetes. I know the sandbox side must be down before I swap in my restored database, but how is that done?*

The dispatcher is the component that manages sandboxes. Scale it to zero replicas, wait up to two minutes for its running pods to disappear, and then delete the sandbox pods:

```bash
kubectl -n cma scale deployment cma-dispatcher --replicas=0
kubectl -n cma wait --for=delete pod -l anthropic.com/role=dispatcher \
  --field-selector=status.phase=Running --timeout=2m
kubectl -n cma delete pod -l anthropic.com/role=sandbox
```

Repeat all three commands once per environment, putting that environment's namespace after `-n` where the example shows `cma`. With every environment handled, stop the servers next and only then rename the databases.